`inventory` is the tab of the claude-for-manufacturing consolidated dataset that holds on-hand quantity by part and location. It has one row per part per location, joins on part, and carries on-hand qty and location as fields. A single on-hand total placed on the `parts` tab does not count as this tab. The contract gives the reason in four words: "Containment needs the location."